The Computer Use Demo in Claude Quickstarts (GitHub repository anthropics/claude-quickstarts) provides an environment and tools that Claude can use to control a desktop computer. It demonstrates Claude's computer use capabilities and supports the `computer_toolset_20260801` toolset shape, which the repository's README calls the latest. In that shape, each computer action is a member tool, and the model calls the member tool by name.